**When a full hostname and a bare subdomain could both match**

Suppose `routes` contains the key `wiki` and also the full hostname `wiki.<tunnel-domain>`. A request for that hostname goes to the full-hostname entry, because an exact match is tried before the `tunnel_domain` suffix is removed and the leftover subdomain compared. Whichever entry wins, the path and query string pass to the upstream MCP server as sent and are ignored in the decision. This behavior is route matching in the proxy of MCP tunnels on Claude Platform (research preview).